The Extend plugin for Claude, which processes documents from chat, includes four tools named for creating its document-processing components: `create_classifier`, `create_extractor`, `create_splitter` and `create_workflow`. Its tool list in the Claude marketplace also contains `classify_document` and `deploy_workflow_version`. The first of those two is named for classifying a document, and the second for deploying a version of a workflow.